An existing Claude API integration built one release behind Fable 5.2 or Mythos 5.2 can keep running, because that previous version is still served. The IDs it uses are `claude-fable-5-1` for Claude Fable 5.1 and `claude-mythos-5-1` for Claude Mythos 5.1. Fresh projects are better started on `claude-fable-5-2`, or on `claude-mythos-5-2`, which only verified organizations can access.